The `fees` field of a TRES Finance rollup rule (a rule that aggregates repetitive sub-transactions per interval) has three values. `INCLUDE` takes transactions plus their fees, `EXCLUDE` takes transactions without fees, and `ONLY` takes just the fee sub-transactions, selecting both GAS and FEE. According to the tres-rollup-rules skill in the TRES Finance plugin for Claude Code, a gas/fee rollup uses `fees: ONLY` by itself. Adding `subtxType: GAS` alongside it is redundant and wrongly drops the FEE sub-transactions.